# Where Claude requests can be traced with OpenTelemetry

A team that calls Claude through Microsoft Foundry, Claude Platform on AWS, Amazon Bedrock (bedrock-runtime included), Claude Models on Google Cloud in either its Google managed or Anthropic managed form, or directly through the Claude API can rely on OpenTelemetry support that is stable rather than beta. The tracing data comes from two emitters. When the Anthropic SDK produces a span, it is called an SDK span. When the Claude API produces one, it is called an API span.